`config: {type: "self_hosted"}` creates a Claude Managed Agents (beta) environment whose `bash`, file operations and code run in a container on the developer's infrastructure. Such a sandbox has no `/mnt/session/outputs/`, the directory that the Files API captures in cloud sandboxes, and its worker does not upload deliverables. The replacement has two parts. The developer names an output directory under the working directory in the agent's system prompt, giving its full path, and then collects the files from that directory without the Files API.